Marco, a release engineer, wants to pull a copy of one call-routing design out of Zoom before his colleagues change it, and then make the revised design the published one once they finish.

Both steps are operations on a flow in the Zoom Contact Center API, as listed in the Zoom plugin's reference in Anthropic's knowledge-work-plugins repository. Exporting is a GET on the flow's `export` sub-path, with operation ID `ExportFlow`. Publishing uses PUT on the `publish` sub-path, with operation ID `PublishFlow`:

```
GET /contact_center/flows/{flowId}/export
PUT /contact_center/flows/{flowId}/publish
```

Marco replaces `{flowId}` with the flow's ID and prefixes each path with the base URL `https://api.zoom.us/v2`. The two calls use different methods, so his script cannot treat them as the same kind of request.